**Access tokens, platform credentials and avoidable losses**

A developer testing long, pausable turns directly against the Claude API can sign in interactively with the CLI and let requests draw their access token from that sign-in, or choose another supported credential. Running the same work through a cloud platform changes the setup: that platform's own credentials apply, along with platform-specific rules. Read those rules first, since several exist to keep you from losing a token or paying more. These checks precede any use of the Resumable Messages beta, including when the SDK resumes for you.